Wanting to talk with Claude and needing an answer about Claude lead to different destinations. A person with a question can contact Anthropic's support team at https://support.claude.com/ or bring it to the Discord community at https://www.anthropic.com/discord. A person who simply wants a conversation with Claude should go to the chat site, which is claude.ai.